**Q: E-discovery platforms that work with Claude?**

A: Three appear under e-discovery and review in Anthropic's article "Claude for the legal industry," each as an MCP connector that lets Claude interact with the platform. Consilio gives Claude a client's own live matters and Consilio's Aurora Legal AI, with every response scoped to what the user is already entitled to see. Everlaw, a litigation platform, lets Claude search, organize and retrieve documents from Everlaw projects using metadata, keywords and document types, with direct review links. Relativity lets Claude stand up matters, shape workspace schema, govern access and analyze usage in RelativityOne, its AI platform for legal data intelligence.